An onboarding tracker at a manufacturing firm should show who is in the company's Claude Enterprise engineering organization, earliest joiners first. At present a manager types the roster in by hand.

The List organization users endpoint of the Compliance API, `GET /v1/compliance/organizations/{org_uuid}/users`, returns a paginated list of one organization's users, sorted by organization join date ascending. It takes `limit` and `page` query parameters and needs a Compliance Access Key with `read:compliance_user_data`.

```bash
curl --fail-with-body -sS -G \
  "https://api.anthropic.com/v1/compliance/organizations/91012d09-e48b-438e-a489-1bebfd8fa6f9/users" \
  -H "x-api-key: $ANTHROPIC_COMPLIANCE_ACCESS_KEY" \
  -H "anthropic-version: 2026-10-21" \
  --data-urlencode "limit=500"
```

Each record in `data` has `id`, `full_name`, `email`, `organization_role` and `created_at`. The tracker can render rows in the order received, and it fetches further pages by sending `next_page` as `page` when `has_more` is `true`.